A marketing agency on a Claude Team plan has just finished onboarding its copywriters. Elena, the agency's founder and the Primary Owner of the organization, has decided to change whether her writers can rate Claude's answers with a thumbs up or thumbs down. She has started drafting a support request to ask Anthropic to do it for her.

She can make the change herself. On Claude Team and Enterprise plans, a Primary Owner or Owner uses the toggle for the "Rate chats" setting to change it for the organization. That toggle manages whether members can submit thumbs up / thumbs down feedback to Anthropic. Elena finds Rate chats, moves the toggle to the position she wants, and the setting is changed for her agency's organization.